A travel booking site sorts its support tickets with Claude, using code that checks the help desk on a timer. At first the timer fired every few seconds, and most checks came back empty. The developer then stretched it to once every few hours, and travelers with missed connections waited far too long to reach the right team.

Both symptoms come from the pitfall of pull-based Claude ticket routing, the approach in which code pulls the latest tickets on a schedule and routes them at pull time. A pull frequency that is too high might make unnecessary calls to the support ticket system. One that is too low might make routing overly slow.

She can tune the frequency between those extremes. If the help desk's APIs allow it, she can also move to push-based routing, where webhook events trigger her service through a public endpoint.